# Troubleshooting: a Claude Tag Bundle change doesn't seem to take effect

These entries cover the Claude Tag API, which is in beta for Claude Enterprise organizations only. A Bundle is a named package of access and optional instructions that is attached to Slack channels or workspaces; one such attachment is called a Bundle target.

**Claude still has the Bundle's access after a detach.**
The likely cause is a second attachment. Detaching deletes just the one Bundle target named in the request, and access continues through any other. A common case is a Bundle attached to both a channel and that channel's workspace, since a workspace attachment reaches its channels. See where the Bundle is attached to find what remains.

**An ongoing session still has the Bundle's plugins or instructions.**
This can happen even when the detach succeeded. Running sessions in the channel or workspace are told by Claude Tag that their access changed, yet they might retain the plugins and instructions that came from the Bundle.

**The updated instructions aren't showing up in a session.**
Check when the session began. Edited Bundle instructions go only to sessions started after the update, so an older session doesn't get the new text.

**The Bundles in a channel differ from what was expected.**
Find out whether the channel has been shared with another workspace. Sharing a channel in that way alters which Bundles apply in it.

**An attachment can't be added or removed through the API.**
On-call setups are outside the API's reach in two ways. The Bundle of an on-call setup can be neither attached nor detached by API, and attachments can't be changed in a channel or workspace that the on-call setup manages.